# Console and Enterprise organizations in the Claude Admin API: a comparison

Two kinds of organization can call the Claude Admin API, the interface for managing members, invites and other organization resources programmatically: Claude Console organizations and Claude Enterprise (claude.ai) organizations. They differ in how a caller gets access and in what the API can do to an admin.

| Question | Claude Console organization | Claude Enterprise organization |
| --- | --- | --- |
| Which Admin API key is used? | Console Admin API key (`sk-ant-admin...`) | Enterprise Admin API key, created in claude.ai |
| Can the API remove an organization admin? | Yes, with the right credential, apart from a few organizations | No |

## Getting access

On the Console side, access follows the organization role. Of the five roles (`user`, `claude_code_user`, `developer`, `billing` and `admin`), only `admin` lets a person create a Console Admin API key or sign in with the `org:admin` scope. A `developer` can manage API keys, but that role isn't enough for either of these two credentials.

An Enterprise organization doesn't use the Console key. Its requests carry an Enterprise Admin API key instead.

## Removing an admin

A Console organization can generally remove an admin through the API, provided the request carries the right credential. One exception matters to anyone writing automation: in a few organizations, the removal request returns a 400 error whichever credential is sent, so switching credentials doesn't help there.

Enterprise organizations have no API route for this action. Their admins are removed in claude.ai organization settings, at https://claude.ai/admin-settings.

A tool that serves both kinds of organization therefore needs separate credentials and separate handling for admin removal.